The vendor-ai-review skill in Anthropic's claude-for-legal repository defines four severity ratings for vendor AI contract terms, calibrated against the positions in the team's playbook. 🟢 Aligned means at or better than the standard position. 🟡 Note means within fallback but worse than standard, flagged for awareness and not a blocker. 🟠 Significant means outside the standard position but within fallback, and it needs a redline before signing. 🔴 Critical means outside fallback: deployment should not proceed without resolution, and the issue is escalated as the playbook directs.